A research assistant who sent survey answers to Claude in bulk looks up her job by ID and is puzzled. The reply lists timestamps, a status and some counts, but none of the output she was waiting for. Nothing is broken. In the Claude API, the Retrieve a Message Batch endpoint (`GET /v1/messages/batches/{message_batch_id}`, in the beta reference) returns a `BetaMessageBatch` object describing the batch. The results live at another address, which the response gives in its `results_url` field:

```json
"results_url": "https://api.anthropic.com/v1/messages/batches/msgbatch_013Zva2CMHLNnXjNJJKqJ2EF/results"
```

Getting the output therefore takes two steps. She first retrieves the batch and reads `results_url` from the JSON, and then she sends a request to that URL to access the Message Batch's results.